**A developer enabled PR Steward and the earlier value is null. Was it off before?**

Not necessarily. PR Steward is the setting that lets Claude look after a user's pull requests. In the Compliance API, a change to the user's own setting appears as a `claude_code_pr_steward_enabled` entry in the `updates` array of a `claude_user_settings_updated` activity. Its `current_value` and `previous_value` are optional, each boolean or null.

When `previous_value` is missing or null, the user had saved no setting of their own, so the organization's setting applied to them until this change.

```json
{
  "type": "claude_code_pr_steward_enabled",
  "previous_value": null,
  "current_value": true
}
```

This entry alone doesn't show what the organization's setting was.